**Customer says their profile is "already linked"**

*I sent a customer "Apply from a vendor's link" so they can apply to Anthropic for Enterprise Frontier Safeguards (EFS). They replied that they've already linked the user profile for their internal use. Should I generate an enrollment link anyway?*

You can skip it. That reply is the one case where no enrollment link is needed. The usual order, once the customer's user profile exists on Claude Platform, is to send them "Apply from a vendor's link" and then create an enrollment link for the user profile when they're ready. Only when a customer tells you that they already linked the profile for their internal use do you leave the enrollment link out.